**`network.tlsTerminate.extraCaCertPaths` in srt**

`network.tlsTerminate.extraCaCertPaths` names PEM CA files that Anthropic Sandbox Runtime (srt) appends to its trust bundle, after the MITM CA and the host's roots. A site-local root such as an internal mTLS CA must be in the bundle, because the trust env vars srt sets (`SSL_CERT_FILE`, `GIT_SSL_CAINFO`, ...) replace each tool's own trust configuration. Only `CERTIFICATE` blocks are copied, so a private key in a combined PEM is never exposed. Missing, unreadable or certificate-less files are skipped, which makes paths present on only some hosts safe to list.

```json
"extraCaCertPaths": ["/etc/internal-mtls-roots.pem"]
```